A risk detection check in self-hosted Claude Managed Agents has four steps and involves your team, your server, and Claude. First, for each new or changed session, your server sends the session and the agent's setup to Claude. Second, Claude returns findings to the server. Third, if automatic pause is turned on, the server pauses agents that have several high-risk sessions. Fourth, the server gives your team the results and alerts.